With `sandbox.idleTimeout`, the `cma-sandboxes` Helm chart decides how long a Claude Managed Agents (beta) session can sit idle before its Kubernetes pod stops. The default is 30 minutes. Stopping the pod leaves the session's `/workspace` volume in place, and the volume remains until the session ends. When another message arrives for the session, a pod starts on that same volume.